**Both containers show as running. Is that enough proof that my Compose change to the Claude Enterprise MCP tunnel worked?**

No, the check is done in two logs. First, the proxy's log, shown by `docker compose logs mcp-proxy`, should contain `mcp-proxy listening`. Second, read the tunnel client's log:

```bash
docker compose logs tunnel-client
```

It should show `relay authenticated`, and it should have no `at capacity` line. Both parts matter, so a log with `relay authenticated` and `at capacity` together fails the check. When the tunnel client's log doesn't match, look up the cause among the tunnel client errors. When the proxy line is missing, run `docker compose stop tunnel-client`, correct the error and repeat the full recreate command. Run these commands in the install's deployment directory.